**Handling a label that is hard to read**

When text on a floor plan is cut off, overlapped, rotated, small or low in contrast, no machine from the plant's data should be matched to it. The instruction instead is for Claude to show the text as read, with a question mark, so the user can fix it. Such labels carry the read mark `unsure`, and the rest are marked `clear`. Every label receives one of the two marks in the floor-view setup of the `daily-production-report` skill in Claude for Manufacturing.